**Q: Are examples in a prompt worth the effort?**

Anthropic says they are. When it announced example management for the Anthropic Console on October 14, 2024, it called adding examples to prompts one of the most effective ways to improve model response quality, especially for getting Claude to precisely follow a specific output format. Anthropic listed three things that examples increase:

- **Accuracy**, because examples reduce misinterpretation of instructions.
- **Consistency**, because they ensure the desired output formatting.
- **Performance**, because they boost Claude's ability to handle complex tasks.

Anthropic made these claims about Claude in general and tied them to no particular model version.